Three questions can reopen a stalled spatial transcriptomics study of interactions between antigen-presenting cells (APCs) and T cells in the tumor microenvironment. What else could measure these interactions? What other interactions matter in tumors? Where else do APC-T interactions matter? Each one releases something the project had held fixed: technique, cell types and context, in that order. This lecture example is how the Problem Inversion Strategies reference, part of the scientific-problem-selection skill in Anthropic's Bio-Research plugin, illustrates its Unfix Parameters strategy.